**`except OSError` around journal writes**

`except OSError` wraps the save step of `journaled`, the helper that stores subagent results in Anthropic's Python orchestration mode example for the Claude API. If writing fails, the error goes to stderr as `[journal] write failed: ...` and the computed result is returned anyway, since a failed write must not lose finished work. Reading is equally tolerant, because `_load_journal` falls back to an empty dict:

```python
def _load_journal() -> dict:
    try:
        with open(JOURNAL_PATH) as file:
            return json.load(file) or {}
    except (OSError, json.JSONDecodeError):
        return {}
```